The Regulatory Legal plugin is optional when drafting a compliance brief in Claude Cowork. It supplies /policy-diff and other regulatory-change skills as a starting point, but the brief does not depend on them. If an admin manages plugins and Regulatory Legal is not available yet, the user skips the plugin step. A plain prompt asking Claude to read the regulation against product descriptions and current policies and draft the brief works without it.